**Edited permissions that change nothing**

Mei's fintech team prefers GitHub Apps to OAuth apps, so she used one when connecting Claude Desktop, deployed on third-party inference, to GitHub. She then edited the list of OAuth scopes in the configuration and saw no difference in what Claude could do.

That is expected. The local GitHub connector, the server bundled in Claude Desktop, accepts a GitHub App in place of an OAuth app when its client ID goes in the `clientId` field of the `managedMcpServers` entry:

```json
{
  "name": "GitHub",
  "server": "github",
  "clientId": "GITHUB_APP_CLIENT_ID"
}
```

With a GitHub App, the entry's `scope` field is ignored, and permissions come from the app registration itself, so that is where Mei has to change them. The app must also be installed wherever users need access.